Amazon Bedrock is a fully managed service that makes leading foundation models accessible via an API. Its purpose, as Anthropic explained in an August 23, 2023 announcement, is to make it easier for businesses to build and scale applications based on generative AI. That announcement reported that Anthropic's Claude 2 model had become available to customers on Amazon Bedrock.